`session.updated`, `session.status_terminated` and `session.deleted` are the Claude Managed Agents webhooks (beta) that follow editing, archiving and deleting a session. The first reports changed properties, such as a new name or configuration. The second fires when the session is archived, and also after an unrecoverable error. The third means permanent deletion, so there is no session object left to fetch and the event is final.